Getting diligence results into a deal folder, Google Drive, iManage or Box is a job for the deploy pipeline, according to the README of the `diligence-grid` cookbook in anthropics/claude-for-legal. Keeping uploads out of the agent preserves the isolation of its Write tier, so the worker that writes files should not receive an upload MCP. That worker, `grid-writer`, leaves its results in `./out/` as `diligence-grid-<date>.csv`, `diligence-grid-<date>_sources.csv` and `diligence-grid-<date>-summary.md`.